**Q: A teammate edits our telemetry destination's workspace list by hand, outside Terraform. My understanding is that the next apply with the Anthropic provider will revert those edits. Is that right?**

A: That's right. When a workspace is added to or removed from an `anthropic_telemetry_destination`'s list outside Terraform, the difference shows in the plan, and the apply undoes the change. Undoing it has a practical effect: it can start or stop that workspace's export.

If the list is meant to be managed outside Terraform, put this setting in the resource's configuration so that Terraform ignores changes to `workspaces`:

```terraform
lifecycle { ignore_changes = [workspaces] }
```